**Helping an agent spread its work across a token limit**

Diego's data-cleanup agent spends most of its allowance on early exploration and has little left for the actual fixes. He has tried adding "be economical" to the prompt, which gives the agent no number to work with.

Version 0.2.84 of the Claude Agent SDK for TypeScript added the `taskBudget` option. The release described it as API-side token budget awareness, intended to allow tool use to be paced within a token limit. Tokens are the units in which model input and output are counted. Diego can set `taskBudget` so that the limit is communicated through the API instead of through a vague instruction.

The same release exported the `EffortLevel` type, which at that version was:

```ts
'low' | 'medium' | 'high' | 'max'
```

Diego's settings screen can reference that type directly instead of redeclaring the values.